The `anthropics/claude-for-financial-advisors` repository, which holds Anthropic's Claude for Financial Advisors plugin, is labeled a reference implementation. According to its README, it is not actively maintained or monitored and is not accepting contributions. Issues and pull requests may not receive a response. The project is provided AS IS, without warranty.